**I believed grader verdicts only existed as stream events, so missing one meant losing it. True?**

Not so. In Claude Managed Agents (beta), the session object itself carries an `outcome_evaluations` list. Each entry has an `outcome_id`, which looks like `outc_01a...`, and a `result`, such as `satisfied`.

That gives you two ways to check on an outcome, the rubric-graded goal you set with `user.define_outcome`. You can watch the event stream for `span.outcome_evaluation_end`, or you can poll by retrieving the session and reading `outcome_evaluations`. A scheduled job that wakes up periodically can use the second route. The streamed event also includes fields such as `explanation`, `iteration` and `usage`, which matter if you want the grader's stated reasons for its verdict.